What a company will accept from its vendors is recorded separately from what it offers its customers in Anthropic's commercial-legal plugin (claude-for-legal repository). The topics stay the same on both sides: limitation of liability, indemnification, data protection, term and termination, governing law and venue, and an entry called "The one thing." The calibration is what differs, since the buyer's positions are set by what the company takes from vendors. The buyer's version is the purchasing-side playbook and the seller's version is the sales-side playbook, both kept in the team's practice profile.